To get research notes into Notion, a developer at a ski-resort booking service wrote a small glue script that takes the agent's text and posts it. He would rather the agent write the page itself.

The Field monitor quickstart for Claude Managed Agents connects its agent to Notion through an MCP server, an external server whose tools the agent can be given. Two entries in the `agent.md` frontmatter do it:

```yaml
mcp_servers:
  - name: notion
    type: url
    url: https://mcp.notion.com/mcp
tools:
  - type: agent_toolset_20260401
  - type: mcp_toolset
    mcp_server_name: notion
```

The `mcp_servers` entry declares a URL-type server at `https://mcp.notion.com/mcp` and names it `notion`. The `mcp_toolset` entry in `tools` then refers back to that server by the same name, through `mcp_server_name: notion`. Field monitor's last step uses Notion as its destination, writing a dated digest page under the team's field-watch database.